Each node reserved for self-hosted Claude Managed Agents sandboxes under `runc`, the standard container runtime, carries the label `cma.anthropic.com/sandbox-node=true` and the taint `cma.anthropic.com/sandbox-node=true:NoSchedule`. The Kubernetes RuntimeClass needs a matching entry for both. The label is matched by a `nodeSelector` of `cma.anthropic.com/sandbox-node: "true"`. The taint is matched by one toleration with `key: cma.anthropic.com/sandbox-node`, `operator: Equal`, `value: "true"`, and `effect: NoSchedule`. Both entries sit in the `scheduling` block, which the `runc` RuntimeClass must keep.